**Choosing who counts toward approval in Claude Approvals**

Suppose a change needs two people, one of them from the `acme/payments` team. Claude Approvals handles this when a rule's verdict in `.claude/approvals.yml` writes `seats` as a list of sets:

```yaml
verdict:
  claude: comments
  seats:
    - { count: 2, from: humans }
    - { count: 1, from: acme/payments }
```

Both sets must be filled, and a payments team member can count in both at once. Each set pairs a `count` between `1` and `16` with `from`, a people list naming eligible accounts. Writing only a number, as in `seats: 2`, means a single set drawn from `humans`.